**How to pair a Slack workspace with Claude Tag**

Pairing links a Claude organization on a Team or Enterprise plan to Slack so that Claude Tag, Claude working in Slack channels, can join the workspace like a new member with its own profile. It takes an Owner (or Primary Owner) of the Claude organization and a Slack workspace admin, who can be the same person.

The Owner works on claude.ai under Organization settings › Products › Claude Tag (claude.ai/admin-settings). All setup happens there apart from installing the Slack app, sending the connect message, and installing the Claude GitHub App if you connect GitHub.

1. The Slack workspace admin adds the Claude app from the Slack Marketplace.
2. The admin picks a channel that has no guests and belongs only to this workspace, since Claude Tag can decline to reply in guest channels, and runs `/invite @Claude`. Claude posts a short welcome.
3. The admin sends `@Claude connect` as a new message with no other text. Claude replies with a one-time pairing code visible only to the sender. It expires 15 minutes after generation.
4. The Owner enters the code in the `Paste the pairing code` field. `Connected to` and the workspace name appear when the code is accepted.
5. The Owner clicks `Pair workspace`.

On Slack Enterprise Grid, a Slack Org Owner or Org Admin who sends the connect message gets two codes. The `workspace_…` code pairs one workspace, and the `enterprise_…` code pairs the whole grid. Choose the grid code if one-to-one DMs should work for everyone, because they work only for people whose home workspace is paired.

If you leave the setup page, the pairing is saved. Your choices on the Launch step aren't.